A junior acquisitions attorney must sort a target's contracts by what happens when ownership changes and by whether they can be transferred. He needs consistent categories rather than free-form notes.

The example M&A diligence schema in the tabular-review skill (corporate-legal plugin, Anthropic's claude-for-legal repository) handles both as `classify` columns, which return one value from a fixed list:

```yaml
- id: change_of_control
  label: "Change of Control"
  type: classify
  options: [silent, consent_required, consent_not_unreasonably_withheld, automatic_termination, notice_only]
  prompt: "Does the agreement address a change of control of the target? What does it require?"
- id: assignment
  label: "Assignment Restrictions"
  type: classify
  options: [silent, consent_required, consent_not_unreasonably_withheld, freely_assignable, assignable_to_affiliates]
  prompt: "Can the target assign this agreement? What restrictions apply?"
```

The lists share `silent`, `consent_required` and `consent_not_unreasonably_withheld`. Change of control adds `automatic_termination` and `notice_only`, while assignment adds `freely_assignable` and `assignable_to_affiliates`.